# Which members of a Java tool class become tool parameters?

A tool class is a Java class that the Anthropic Java SDK turns into a tool definition for Claude. It is passed to `addTool(Class<T>)` on the builder of the beta `MessageCreateParams` class (package `com.anthropic.models.beta.messages`), and the SDK derives a JSON schema for the tool's parameters from it. Java visibility and the contents of that schema do not always need to match, and two annotations handle the mismatch in opposite directions.

| Member | Goal | Annotation |
|---|---|---|
| `public` field or getter method | Leave it out of the schema | `@JsonIgnore` |
| Non-`public` field or getter method | Bring it into the schema | `@JsonProperty` |

```java
@JsonClassDescription("Look up train departures from a station")
static class FindDepartures {

    @JsonProperty
    @JsonPropertyDescription("The station name, e.g. Union Station")
    private String station;

    @JsonIgnore
    public int lookupsMade;
}
```

Here `station` is private, yet it appears as a parameter because it carries `@JsonProperty`. The counter `lookupsMade` is public so that other code can read it, and `@JsonIgnore` excludes it from the generated schema.

The two annotations on `station` have similar names and separate jobs. `@JsonProperty` decides that the member is included. `@JsonPropertyDescription` attaches a detailed description to the parameter.

Three of the five schema annotations for tool classes therefore apply to individual members: `@JsonIgnore`, `@JsonProperty` and `@JsonPropertyDescription`. The remaining two, `@JsonClassDescription` and `@JsonTypeName`, go on the class itself, where they supply the tool's description and its name.